"Building Products on Claude Opus 4.6 — A Customer Success Story with Shortcut and Hex" is aimed at two audiences: people evaluating Claude Opus 4.6 for their product, and people already building on it. Anthropic promises both groups concrete, practitioner-level insights that they can use immediately. The webinar is offered on demand and features product builders from Shortcut and Hex.